# Pre-launch checklist for the browser use tool

Before shipping an application in which Claude operates webpages through the browser use tool (`browser_toolset_20260801`), work through these questions.

**Is the platform covered?** The tool is stable on all of the following: the Claude API, Amazon Bedrock, Amazon Bedrock (bedrock-runtime), Claude Platform on AWS, Microsoft Foundry, and Claude Models on Google Cloud in both its Anthropic managed and Google managed forms.

**Is the model supported?** Fourteen models work with the tool: `claude-opus-5-6`, `claude-opus-5-5`, `claude-opus-5`, `claude-opus-4-8`, `claude-sonnet-5-6`, `claude-sonnet-5-5`, `claude-sonnet-5`, `claude-haiku-5-5`, `claude-fable-5-2`, `claude-fable-5-1`, `claude-fable-5`, `claude-mythos-5-2`, `claude-mythos-5-1`, and `claude-mythos-5`.

**How is page data handled?** Browser use qualifies for zero data retention (ZDR), subject to restrictions on Covered Models. It is a client-side tool, so browser actions aren't run by Anthropic, and page content isn't retained past standard API handling.

**Have you accounted for live pages?** Claude is working on real sites. Treat whatever a page provides as untrusted input, and remember that an action Claude takes can cause real effects.

**Where does the integration start?** The suggested route is a partner's integration or the browser toolset class that ships with the Python and TypeScript SDKs. Note the difference in status: the tool itself is stable on the platforms above, while the SDK class is in beta. You can also skip both and handle the tool calls in your own code.